**I'm new to Claude Managed Agents. My repo is mounted and the agent has the GitHub MCP server. Is there a special commit endpoint I call to make it fix a bug and push?**

You ask in plain language. Send the session an event of type `user.message` whose content is a text block describing the work. In the Python SDK for the Managed Agents beta, where `session` is the session you created:

```python
client.beta.sessions.events.send(
    session.id,
    events=[
        {
            "type": "user.message",
            "content": [
                {
                    "type": "text",
                    "text": "Fix the type error in src/utils.ts, commit it to a new branch, and push it.",
                },
            ],
        },
    ],
)
```

With the GitHub MCP server connected, the agent can create the branch, make the commit and push it. You can stream the session's events and steer the agent while it works.